# Patent work by hand and with Solve Intelligence: a comparison

Anthropic's case study of Solve Intelligence, a company that builds patent software on Claude, contrasts two ways of doing the same jobs.

| Job | Before AI tools | With Solve Intelligence and Claude |
|---|---|---|
| Drafting an application | The attorney read disclosure materials, interviewed inventors to pin down what made the technology novel, scoped the claims to capture it and wrote the document by hand. | Claude, inside the product's chat assistant, takes in what the attorney already has, such as interview notes or a recording of a client call, and builds the application with the attorney. |
| Building a claim chart | One chart took days of reading, citing and formatting. | A strong first pass takes minutes. |

A claim chart is the table that maps each element of a patent claim against earlier inventions or products.

The assistant has specialized tools for figures, chemical structures and sequence listings. Attorneys therefore begin from the material they hold and do not have to reformat it first.

Manual work carried two costs. Each hour spent on documents was an hour away from the client, and a single missed detail could weaken that client's patent. By 2023, language models could read long technical documents and draft claim language, but whether attorneys could rely on the output was a harder question. Angel Wang, Partnerships Lead at Solve Intelligence, set out the standard this way: "Patent work is not an area where 80% or even 90% is good enough. It has to be legally accurate, otherwise trust erodes."